# Quick reference: continuing, branching and watching work in Claude Code 2.1.330

Claude Code 2.1.330 (November 20, 2026) touched several features that matter when a piece of work runs long or moves between places.

**Repeating work: `/loop` and recurring scheduled tasks.** Their limit went from 7 days to 30 in this release, and they began announcing when they end. Two conditions apply. The session has to keep running, and a task created before 2.1.330 still finishes at the old 7-day mark.

**Switching branch: `claude --teleport`.** In some setups the command stopped running the git commands that switch branch and printed them for you to run. When combined with `-p`, it returns exit code 1 until you have made the switch, so run the printed commands first and then try again.

**Branching a conversation: `/fork` (VS Code).** This command was added to Claude Code in VS Code, and the fork it makes is taken after the conversation's last reply.

**Seeing what is active: `/workflows` (VS Code).** Also new in that release, it brings up the agent map with the workflows that are running.

**Adjusting the chat during long sessions (VS Code settings).** Three settings were added:

- `claudeCode.contextUsageThreshold` determines when the context indicator appears.
- `claudeCode.pinPrompt` lets your own message scroll out of view, where it would otherwise stay pinned.
- `claudeCode.escapeStopsClaude`, when turned off, keeps the Escape key from stopping Claude.

To confirm that your installation includes these changes, check the version:

```bash
claude --version
```